Checking an organization's Claude API token counts and spend does not itself use any tokens, because the requests involved are report reads and no model is called. Access is the limiting factor: an individual account has no credential for these reports, and for organizations the right credential varies with organization type and platform. The reports come from the Usage and Cost Analytics API.